YUV420 (I420) is the format of video frames sent to the Zoom Meeting SDK virtual camera, according to the Zoom plugin's Windows example. A frame starts with a full-size Y plane holding luminance, followed by a U (Cb) plane and a V (Cr) plane, each at half width and half height. The total size is width × height × 1.5 bytes. At 1920x1080, the Y plane takes 2,073,600 bytes and the U and V planes take 518,400 bytes each, for 3,110,400 bytes overall.